The `run` endpoint of a Claude Managed Agents deployment triggers a manual run and creates a session immediately. The explicit `-X POST` matters, since a bodyless curl defaults to GET and returns 405. Here `BASE` is `https://api.anthropic.com/v1` and `H` is an array of the API's request headers.

```bash
curl -X POST -d '{}' "$BASE/deployments/$DEPLOYMENT_ID/run?beta=true" "${H[@]}"
```

Run history is at `GET /v1/deployment_runs?deployment_id=...&has_error=true`, and `POST /v1/deployments/$DEPLOYMENT_ID/{pause|unpause|archive}?beta=true` pauses, unpauses or archives the deployment.